**Q: My coworker says to check for "turn cards" after each hill-climb round, but my report just has links to trace files. What am I supposed to verify?**

You two are using different builders, and the trace spot-check in `/claude-api hillclimb` differs between them. Your coworker has the full viewer (`build-report.mjs`), where one transcript should render as distinct turn cards and not as a single text blob. Your report comes from `build-report-lite.mjs`, so open one linked trace file and confirm that it is a JSON list of `{role, content}` turns:

```json
[
  {"role": "user", "content": "..."},
  {"role": "assistant", "content": "..."}
]
```

On the full viewer, `build-report.mjs <flow> --check` also flags common trace-format mistakes without rendering anything.